Staff at Noor's company are eager to customize Claude for their own work and pass the results around. As the administrator, she worries that reviewing everything will bury her, while reviewing nothing lets anything spread anywhere.

This is the Governance decision in a Claude Enterprise rollout, and the posture can differ by group. Pluto, the example company in Claude Academy's Claude Enterprise course, uses "open build, reviewed spread" for most groups: members build freely and share within their group, and a reviewer looks at anything going beyond it. That lets Pluto's four ordinary units spread what works. Its regulated function, Payments & Trust, is approve-first, meaning that review comes up front, which keeps that team's customizations from becoming a security escalation.

Noor follows the pattern for her ordinary groups and names a reviewer for anything shared beyond a group.